# How to adjust Claude Code's terminal for all your projects

These steps change keybindings, colors, notifications, and the status line in Claude Code.

1. Open or create `~/.claude/settings.json`. Settings saved in this personal file apply in every project you open. You only need to list what you want to change, because unlisted keys stay at their defaults.
2. Paste the JSON below and delete any keys you don't want.
3. Check that the result is valid JSON. Don't annotate it with `//` lines, since Claude Code doesn't accept comments in a settings file.

```json
{
  "editorMode": "vim",
  "theme": "light-daltonized",
  "spinnerTipsEnabled": false,
  "preferredNotifChannel": "terminal_bell",
  "statusLine": {
    "type": "command",
    "command": "jq -r '\"[\\(.model.display_name)] \\(.context_window.used_percentage // 0)% context\"'",
    "padding": 2
  }
}
```

The first three keys change how the interface looks and responds. With `editorMode` set to `vim`, the prompt uses Vim keybindings. The `light-daltonized` value of `theme` is the colorblind-friendly light theme. Setting `spinnerTipsEnabled` to `false` removes the tips that rotate under the spinner.

The value `terminal_bell` for `preferredNotifChannel` makes notifications ring the terminal bell, for example when a task finishes or a permission prompt is waiting for you.

Finally, `statusLine` adds a line below the prompt. Its `type` here is `command`, and the `jq` command prints the model's display name in brackets followed by the percentage of context used. The `//` inside that command is part of a JSON string, so it isn't a comment and should stay.